Preparing a workshop on database-backed agents, an instructor wants to project the code that searches the data and the code that holds the agent at a gate. He opens the helper files for Anthropic's "Fraud Review Agent with MongoDB Atlas and Claude Managed Agents" cookbook and finds neither.

He is looking in the wrong place. The `mongodb_on_cma` package in the claude-cookbooks repository is only setup boilerplate, holding what the notebook imports rather than reads. The teaching code lives inline in the notebook itself. Three things are defined there: the four retrieval pipeline builders, the custom-tool handlers, and the `requires_action` gate loop. The cookbook's four retrieval patterns are vector, full-text, hybrid and graph. For his slides, he should open the notebook and take those definitions from it, treating the package's modules as supporting imports.